The campaign-plan skill in Anthropic's marketing plugin gives a retention/engagement campaign five success metrics. Churn rate change measures customer retention improvement. Engagement rate measures interactions with campaign content. NPS or CSAT change measures satisfaction improvement. Upsell/cross-sell revenue measures expansion revenue, and feature adoption measures usage of the promoted features. The plugin is in the anthropics/knowledge-work-plugins repository.